A real estate site sends listing photos to Claude for captions. After upgrading from Claude Sonnet 4.5 to Claude Sonnet 5.6, the token count per photo jumps, although the uploads are the same 2,000×1,500 files.

Claude Sonnet 5.6 has higher limits for each image, both in pixels and in visual tokens, the tokens that an image takes up:

| Limit | Claude Sonnet 4.6, Sonnet 4.5, Sonnet 4, Haiku 4.5 | Claude Sonnet 5.6 |
| --- | --- | --- |
| Long edge | 1,568 pixels | 2,576 pixels |
| Visual tokens | 1,568 | 4,784 |

With the higher ceilings, a 2,000×1,500 image uses about 2.5 times as many tokens as it did on those older models. The requests succeed as before, so the change shows up only in usage. The site's developer should redo the per-photo cost estimate with that multiplier in mind.